The chair of a neighborhood garden committee shares the season's planting plan with four people. One volunteer can only read it, another can leave comments, the co-chair can change it, and a landscaper she invited from outside her organization is helping out. She wonders which of them can save the plan to their own computer. In Claude Docs, as of the December 2, 2026 update, all four can do so for most docs. Viewers, commenters, editors, and people invited from outside the organization can each save a copy of most docs shared with them by exporting. The chair has no need to raise the read-only volunteer's access first. Each person clicks Export on the shared doc and picks the file type they want, for example plain text or PDF.